A recipe-kit subscription company requires a pasted terminal log in each change ticket, showing who published an update and how it was built. This ticket covers Claude's connection to the menu planner.

For an MCP tunnel release in Claude Enterprise, cosign 3 or later does both checks: `cosign verify` for the signature and `cosign verify-attestation --type slsaprovenance1` for provenance. Fill in digests from the MCP tunnel releases page, and expect three `Verified` lines.

```bash
(
  set -- \
    --certificate-identity-regexp '^https://github\.com/anthropics/(mcp-gateway|tunnel)/\.github/workflows/publish\.yml@refs/heads/main$' \
    --certificate-oidc-issuer https://token.actions.githubusercontent.com
  for REF in \
    us-docker.pkg.dev/anthropic-public-registry/charts/tunnel@<chart-digest> \
    us-docker.pkg.dev/anthropic-public-registry/images/tunnel-gateway@<gateway-digest> \
    us-docker.pkg.dev/anthropic-public-registry/images/tunnel-client@<client-digest>
  do
    cosign verify "$@" "$REF" > /dev/null &&
      cosign verify-attestation --type slsaprovenance1 "$@" "$REF" > /dev/null &&
      echo "Verified $REF" || exit 1
  done
)
```

The identity pattern and issuer flags apply to both commands for all three artifacts.